**Worked example: a TypeScript model picker for a Linked billing app**

Arjun's writing app lets customers choose a Claude model and pay through Linked billing, the Claude API beta in which requests are billed to an organization linked to the app. He wants the menu to offer only models that Linked billing supports, so he keeps them in one plain TypeScript module.

```typescript
export const supportedModels = {
  opus: [
    "claude-opus-5-6", "claude-opus-5-5", "claude-opus-5",
    "claude-opus-4-8", "claude-opus-4-7", "claude-opus-4-6",
    "claude-opus-4-5-20251101",
  ],
  sonnet: [
    "claude-sonnet-5-6", "claude-sonnet-5-5",
    "claude-sonnet-5", "claude-sonnet-4-6",
  ],
  haiku: ["claude-haiku-5-5", "claude-haiku-4-5-20251001"],
  fable: ["claude-fable-5-2", "claude-fable-5-1", "claude-fable-5"],
  mythos: [
    "claude-mythos-5-2", "claude-mythos-5-1",
    "claude-mythos-5", "claude-mythos-preview",
  ],
};

export function betasFor(sendsBillingPolicy: boolean): string[] {
  return sendsBillingPolicy ? ["user-profiles-billing-2026-10-01"] : [];
}
```

The object holds seven Opus IDs, four Sonnet IDs, two Haiku IDs, three Fable IDs and four Mythos IDs. A customer who prefers Sonnet can pick from `claude-sonnet-4-6` up to `claude-sonnet-5-6`, and `claude-mythos-preview` appears alongside the numbered Mythos models. Arjun copies the two dated IDs in full.

The helper `betasFor` is his own function, not part of an SDK. It captures the header rule: the beta header `user-profiles-billing-2026-10-01` is required only when a request sends `billing_policy`. His internal evaluation jobs don't send that parameter, so they run without it.

Before trying each menu entry against a test user's linked organization, Arjun trims the prompts. Those trial calls aren't free, because Anthropic charges that organization for every request the app bills to it, just as it charges a customer.